Marketing has retired a slogan, and Chloe must change it everywhere in the web app. A blind find-and-replace would miss reworded versions and would also alter tests and old changelog entries.

Claude Code can be told to find every occurrence first and edit afterwards. The Claude Code prompt library's example for updating copy is:

```text
find every place we say "Sign up free" or a close variant, show me each one in context, then update them all to "Start free trial". leave tests and the changelog alone
```

The prompt covers close variants, asks to see each one in context, and names what to skip. A code migration can follow the same order:

```text
migrate everything from the old logging API to the structured logger: identify every place that needs to change, then make the changes
```

Chloe puts in her own phrases and exclusions before sending the prompt.